**Retry loop bouncing between two fallback credit errors**

*One error tells me to continue the partial response, the next tells me to resend without it. My plan: give up on the token and silently retry. Harmless, yes?*

Giving up on the token is right, but doing it silently isn't harmless. In Claude's fallback credit beta, a refusal's token can't be redeemed when server tools ran and the request also set an output format or forced a tool. The server tools require the continuing form, and the other setting rules that form out. Discard the token.

A retry without the token runs those server tools again and bills them again. Show that cost or the error to your caller, so the second charge doesn't go unseen.